**`Grade` and `Rigor` rows in a k12-check-for-understanding math check: what values?**

Both rows sit in the meta block, the set of labeled rows describing the check, as defined by the skill's math reference in Anthropic's k12-teacher-skills repository. `Grade` is the grade the items are written for. `Rigor` takes one of four labels: Conceptual, Procedural, Application or Mixed.

Claude is told to settle the rigor label from the standard's own verbs. *Understand*, *explain* and *represent* point to conceptual; *fluently*, *compute* and *solve* point to procedural; *use … to solve real-world problems* points to application. A standard spanning two of these is Mixed, with a statement of which item covers which.